# Worked example: sorting incoming emails quickly with Claude Haiku 5.5 (Python SDK)

An online bookshop labels each incoming customer email as `refund`, `shipping` or `other`, and the label has to come back fast. This example builds that request for the Claude API with Anthropic's Python SDK.

**The model.** Picking an appropriate model is among the most direct ways to shorten response time, and the pick weighs speed against the output quality that the job needs. Claude Haiku 5.5 has the fastest response times for speed-critical applications and still maintains high intelligence, so the shop uses `claude-haiku-5-5`.

**The effort level.** On Claude Haiku 5.5, speed and cost are governed mainly by effort, which is passed inside `output_config`. The value `low` is both the fastest level and the cheapest.

```python
import anthropic

client = anthropic.Anthropic()

message = client.messages.create(
    model="claude-haiku-5-5",
    max_tokens=1024,
    output_config={"effort": "low"},
    messages=[
        {
            "role": "user",
            "content": "Label this email as refund, shipping or other. Reply with the label only: [email text]",
        }
    ],
)
print(next(block.text for block in message.content if block.type == "text"))
```

The last line walks through `message.content` and prints the first block whose `type` is `"text"`.

**The output ceiling.** `max_tokens` is a hard limit on how long the generated response can be. Once the response hits it, the API stops the output, possibly partway through a sentence or a word, and the application may have to clean up the result afterward. That bluntness is usually most acceptable for multiple-choice or short-answer tasks such as this one, where the answer sits at the very start.

A one-word label might suggest a tiny limit, but the example keeps 1024. A Claude Haiku 5.5 request should leave room in `max_tokens` for thinking.